**`/terminal-setup` in Claude Code**

`/terminal-setup` adjusts your terminal for Claude Code, and its effect depends on which terminal you use. In VS Code, Cursor, Devin Desktop, Alacritty or Zed, it installs a Shift+Enter keybinding for newlines. In Apple Terminal, it turns off the audible bell instead. In iTerm2, it turns on clipboard access so that the `/copy` command works.

```
/terminal-setup
```